**Questions and answers: reading a Managed Agents memory store from your own code**

These answers cover the Python SDK calls that read memory stores in Claude Managed Agents. A memory store holds small text files, called memories, that persist across agent sessions. The feature is in public beta. The SDK adds the `agent-memory-2026-07-22` header to `client.beta.memory_stores.*` calls, and sending `managed-agents-2026-04-01` alongside it returns a 400.

*Why is there no text in my list results?*
`memories.list` uses `view="basic"` unless told otherwise, and that view returns metadata only. Adding `view="full"` puts `content` in each item.

*Do I need `view="full"` to read a single memory?*
No. `retrieve` already defaults to `view="full"`, which is why `view` matters mainly on list endpoints:

```python
mem = client.beta.memory_stores.memories.retrieve(memory_id, memory_store_id=store.id)
print(mem.content)
```

The memory ID is the positional argument, and the store ID goes in the `memory_store_id` keyword.

*Some results have a path and nothing else. Are they broken?*
Those are `MemoryPrefix` entries, marked `type: "memory_prefix"`. Each is a directory-like node that appears in hierarchical listings and carries just a `path`. Actual files come back as `Memory` entries with `type: "memory"`, and one listing can contain both kinds.

*How do I list one folder without picking up a similarly named one?*
Pass `path_prefix` with a trailing slash. The prefix `"/notes/"` matches `/notes/a.md` and doesn't match `/notes_backup/old.md`.

```python
items = client.beta.memory_stores.memories.list(
    store.id, path_prefix="/notes/", view="full"
)
```

*Can I keep the listing from walking a deeply nested tree?*
Yes. The `depth` parameter bounds the tree walk. It works on a different axis from `path_prefix`: the prefix chooses which part of the store is in scope, and `depth` limits how far down the walk goes.